**The `--json` output of `drop_block_probe.py`**

`--json` output from `drop_block_probe.py`, the first-party Claude API probe for preserved thinking, contains request ids, statuses, entries, headers, digests, token counts and file names. It contains no message content. The probe replays captured conversations to see whether models such as Claude Fable 5.1 accept their earlier `thinking` blocks. Its `--json` output is safe to share once you have searched it for part of your API key or token.